No per-model check is needed before attaching the beta for thinking between tool calls, provided the request goes to the Claude API, Claude Platform on AWS, Amazon Bedrock (`bedrock-mantle`), or Claude Models on Google Cloud in its Anthropic managed or Google managed form. All of them take it on any model and disregard it where it does nothing. A request to Claude Opus 4.5 with deprecated extended thinking interleaves, while on Claude Opus 4.6 the beta is ignored. Its name is `interleaved-thinking-2025-05-14`.